Dana, a 2L, cannot remember everything she told her study assistant months ago, and she suspects that her flashcard app's status is recorded somewhere in there. She wants an overview before touching anything.

Running `/law-student:customize`, a skill in the law-student plugin from Anthropic's claude-for-legal repository, gives her one. Early on, Claude is told to show a "customizable map," a grouped list of the study profile with a one-line summary of each current value. It has eight groups:

- Student profile
- Current classes
- Learning style
- Outline preferences
- Bar prep
- Seed materials
- Study workflow
- Integrations

Dana's question belongs to the last one. Integrations covers the status of document storage and of a flashcard app, if there is one, along with fallbacks. After showing the map, Claude asks which section she wants to adjust.